Before calling Zoom for a given customer, a multi-tenant Marketplace app needs an access token that has not expired. The approach in the partner-built Zoom plugin's Marketplace Publishing & ISV Guide begins by loading the customer's installation record and stopping if it is missing:

```javascript
if (!installation) {
  throw new Error('Account not installed');
}
```

Next it compares `token_expires_at` with the current time. If that moment is in the past, the stored refresh token is used to obtain new tokens, and the new access token, new refresh token and new expiry are written back before the new access token is returned. Otherwise the stored access token comes back unchanged. The function is named `getValidToken(accountId)`.